A café's ordering assistant on Claude Mythos 5.1 gives Claude the menu as a file link at the start of each chat. The owner uploads a new menu to the same address at noon, and morning chats begin failing with 400 errors. The request logs look identical.

The prefix check, which invalidates a thinking block when content before it changes, normally compares what the app sent. For a file sent by URL, it compares what the API fetched instead, so an unchanged address with new contents is a change. Publishing each menu version at its own address leaves the fetched file the same for open chats.

On the Claude API, an MCP tool list is treated the same way: the fetched list is compared. Code that uses the MCP connector must pin each server's tool list in addition to being append-only.